**My agent loop treats anything other than `end_turn` as a failure. It's bailing on `tool_use` and `pause_turn`. Are those errors?**

Neither is an error, and both leave work to continue. They are values of `stop_reason`, the Claude API response field that explains why generation stopped.

When you see `tool_use`, Claude wants to call a tool. Your application should execute that tool and then carry on with the conversation.

When you see `pause_turn`, the model has paused and can be resumed. This value comes up in agentic flows.

Give each its own branch in the loop: run the tool for the first, resume for the second. `end_turn` remains the signal that Claude finished its response naturally.